In her first week as a copywriter at a health-food company, a new hire suspects that writing rules exist somewhere but nobody can point her to them. She wonders whether she must learn special wording to get Claude to look.

Ordinary phrasing is what the Brand Voice plugin's discover-brand skill is meant to respond to. Its description says it should be used when a user asks things like "do we have a style guide", "find our style guide", "where are our brand docs", "discover brand materials", "audit brand content", "discover brand voice" or "find brand assets". Her natural question, "do we have a style guide", is on that list. The skill then coordinates a search for brand materials across the company's connected platforms, such as Notion, Google Drive or Slack.